**Q: I work in operations, I'm not a lawyer, and I've been asked to handle our board minutes. Will the board-minutes skill in Anthropic's corporate-legal plugin give me a final version to adopt?**

Only after an explicit yes about attorney review. Step 4.5 of that claude-for-legal skill is a consequential-action gate. Before minutes are adopted as final, Claude is told to read `## Who's using this` in the plugin's CLAUDE.md. If the Role is Non-lawyer, it asks, "Have you reviewed this with an attorney?" The stated reason is that adoption makes minutes the official record of what the board decided and the primary evidence of authorization for actions taken at the meeting. Without an explicit yes, the skill says not to produce the final adoption-ready version. A marked-DRAFT for attorney review is fine.